**A tunnel pod is still listed: rerun or leave it?**

After the Helm stop sequence for a compromised MCP tunnel in Claude Enterprise, the last command may still show a tunnel pod:

```bash
kubectl -n mcp-tunnel get pods
```

The usual answer is to repeat the stop commands. Leave a pod alone in just two situations. One is a finished CronJob pod on an Argo CD install, from `mcp-tunnel-cert-renew`. The other is a pod of a setup Job that failed, from `mcp-tunnel-setup`, which may remain only until the stored credentials are deleted.